A first draft that misses a requirement can be caught and reworked inside a Claude Managed Agents (beta) session. Say the developer's rubric demands a summary table with one row per competitor. The harness compares each iteration of the report with that rubric, and the agent goes on revising its work until it passes, within the iteration limit. The standard for passing is whatever the developer wrote in the rubric. This behavior comes from starting the session with a `user.define_outcome` event instead of a `user.message`; the two are never sent together as the kickoff.